To hand a note to the model that has just taken over a session, a TypeScript Agent SDK hook returns a string once the switch has happened. Delivery is tied to the new model's traffic: the note goes along with the next request it serves. The string belongs in `additionalContext`, inside the `hookSpecificOutput` of a `PostModelSwitch` hook.

```typescript
{
  hookEventName: "PostModelSwitch";
  additionalContext?: string;
}
```